**Q: Hi! I'm just starting out with the Claude Batch API. For normal Messages calls I use a parameter to say where the model runs. Does that work in a batch, and does it go on the batch as a whole?**

**A:** The parameter you're using is `inference_geo`, and the Batch API supports it. Each request inside a batch can specify its own value, so one batch can hold some requests marked `"us"` (US-based infrastructure only) and others marked `"global"` (any available geography).

`inference_geo` needs a Claude 4.6 or later model, and earlier models don't support it. On those supported models, `"us"` is priced at 1.1x the standard rate, while `"global"` uses standard pricing.